**Q: Our client targets the 2026-07-28 MCP spec, but some servers we connect to still expect `initialize`. Can they work together?**

They can, through detection and fallback. Revisions of the Model Context Protocol (MCP) earlier than 2026-07-28 established a connection-scoped session with an `initialize` handshake, and they allowed servers to initiate JSON-RPC requests. A client or server that interoperates with those revisions detects which era its counterpart belongs to and falls back accordingly. The detection mechanics are transport-specific, so each binding, stdio or Streamable HTTP, describes its own. The specification's versioning rules on backward compatibility cover the fallback and include a compatibility matrix for implementors.